**Putting an icon on a `pptxgenjs` slide**

An icon reaches a slide as base64 PNG data rasterized at no less than 256px, and the data string has to begin with `image/png;base64,`. Working backward, `sharp` does the rasterizing, and its input is SVG markup from `ReactDOMServer.renderToStaticMarkup`. The call that places the result, with `buf` as the rasterized image, is shown below. Anthropic's `pptx` skill (anthropics/skills on GitHub) describes this pipeline and takes the icons themselves from `react-icons`.

```js
addImage({ data: "image/png;base64," + buf.toString("base64") })
```